A Claude Code slash command can assemble a configuration in stages. It first gathers core settings through the AskUserQuestion prompting tool and stores them in `.claude/config-partial.yml`, then shows them to the user along with what they imply:

```markdown
Based on these core settings, you need to configure:
- [Setting A] (because you chose [X])
- [Setting B] (because you chose [Y])
```

Detailed questions driven by those first answers follow and are merged in, and the complete configuration is shown for a final review. These four phases, with frontmatter `allowed-tools: AskUserQuestion, Write, Read`, form the Build Configuration Incrementally pattern in `interactive-commands.md`, from plugin-dev's command-development skill (anthropics/claude-plugins-official).